# Events in the Zoom Video SDK for Web

The Zoom plugin is a partner-built Claude plugin kept in Anthropic's knowledge-work-plugins repository on GitHub. Its video-sdk skill includes a guide to handling events in the Zoom Video SDK for Web. The guide groups five families under the heading "Critical Events (Must Handle)": connection, participant, video, audio and screen share events. It describes them as essential for any Video SDK application.

## Subscribing and unsubscribing

An app listens for an event by passing the event's name and a callback to `client.on`. The callback receives a payload, which is the data that describes what happened. To stop listening, the app passes the event name and the handler function to `client.off`.

```javascript
// Register event listener
client.on('event-name', (payload) => {
  // Handle event
});

// Remove event listener
client.off('event-name', handlerFunction);
```

## The connection event

The guide labels `connection-change` as required. Its payload has two fields, `state` and `reason`. The four states in the guide are 'Connected', 'Reconnecting', 'Closed' and 'Fail'.

## The participant events

Three events track who is in the session. `user-added` fires when a participant joins, and `user-removed` fires when one leaves. `user-updated` fires when something about a participant changes, such as the name, mute status or video status.

All three deliver an array of participants, so a handler loops over the payload and reads fields such as `user.displayName` and `user.userId` from each entry:

```javascript
client.on('user-added', (payload) => {
  // payload is array of participants
  payload.forEach(user => {
    console.log('Joined:', user.displayName, 'ID:', user.userId);
    createParticipantUI(user);
  });
});
```